**What preserved thinking asks of your code**

Preserved thinking is the Claude API's link between a thinking block, which holds Claude's reasoning, and the conversation content that preceded it. The practical consequence for an agent is a single rule about `messages`: new entries go on the end, and existing entries stay as they are. Each user question, each whole assistant response and each batch of tool results is appended in order. Going back to reword an old question or alter a past tool result changes what later thinking blocks were tied to.